A company that sells scheduling software to bus operators built its timetable assistant on the Claude API, relying on Claude Opus 5.5 to reason before answering. The infrastructure team now plans to serve it through Microsoft Foundry and asks whether that reasoning is available there or is only experimental.

The feature is thinking, set with the `thinking` field of a Messages API request, and it is stable on Microsoft Foundry. It is also stable on the Claude API, Amazon Bedrock, Amazon Bedrock (bedrock-runtime), Claude Platform on AWS, and Claude Models on Google Cloud, both Anthropic managed and Google managed.

Thinking is eligible for ZDR (zero data retention), with restrictions that apply to Covered Models. Some options remain in beta although the feature is stable: `block_binding` and the `display` values `"updates"` and `"titles"` each need their own beta.